Verification rituals and emphasis boosters are two prompting anti-patterns described in Anthropic's article "Reducing cost and improving performance with Claude Platform". Anthropic planted both in prompts for a customer support benchmark. With Opus 5, the verification ritual "verify twice" used unnecessary tokens by duplicating the order lookup on every refund. The emphasis booster "be maximally thorough" became dozens of knowledge-base searches that the tickets did not need.